**Fetching the rest of a truncated rate-limit listing**

A page-size cap can cut off a listing of a workspace's rate limits on the Claude API before all entries are delivered. To continue, repeat the List Workspace Rate Limits request with the cursor that the last response supplied, and stop once that cursor is `null`, which signals that nothing is left. The cursor is opaque: it arrives in the `next_page` field and goes out in the `page` query parameter.

```
GET /v1/organizations/workspaces/{workspace_id}/rate_limits?limit=10&page={next_page}
```